Pass/fail grading and continuous scoring call for different summaries, and the Claude API skill's hillclimb report treats them separately in each cell. If a case is graded pass or fail and repeated three times with two passes, the cell gives the share of passing reps as `67% (2/3)`; this pass-rate display applies to binary metrics with `reps > 1`. When the score is a float, the cell reads `mean ± sd` instead.